**I'm fairly new to this. I work in the terminal, but sometimes I'd rather use the Claude desktop app for the folder I'm in. Can I jump over from the command line?**

You can, starting with Claude Code 2.1.285, which added the `--desktop` flag. On its own it opens the Claude desktop app on your current directory:

```bash
claude --desktop
```

To open the desktop app on a session instead of just the directory, combine the flag with `--continue` or with `--resume <id>`:

```bash
claude --desktop --continue
claude --desktop --resume <id>
```

In the last command, `<id>` stands for the ID of the session you want.